A reader after the safety evaluations of Claude Opus 4.8, or the decisions on deploying it, needs a different document from a reader who wants the prompt that the model is given on claude.ai and in the Claude apps. Evaluations and deployment decisions belong to the system card, found at https://www.anthropic.com/claude-opus-4-8-system-card. The prompt text is on the system prompt page instead, whose address is https://platform.claude.com/docs/en/release-notes/system-prompts/overview#claude-opus-4-8.